**Model list and Disabled models count as one setting (Enterprise Admin Console)**

When the Enterprise Admin Console combines a user's ranked per-group permission policies for Claude Desktop 3P, it treats the model list and **Disabled models** as a single setting. If a policy sets either one, the user can get a model that a lower-ranked policy leaves out of its list or turns off. The organization-wide **Disabled models** list is different: it applies in every case, whichever policy wins.